Qodo's Claude-based platform shortens review cycles for the teams that use it, according to Anthropic's customer story. It gives actionable recommendations that can be applied directly, which prevents pull requests from going stale or being abandoned. Qodo also generates clear pull request (PR) descriptions that help developers understand AI-generated code, and it checks that code complies with ticket requirements.